Tom, a managing director, is asked by his deal team whether they may connect Claude to their data room, the online workspace for a live acquisition. He wants to know who the connection was designed for and what is promised about disruption and security.

The Datasite listing in the Claude marketplace says the plugin is "Built for advisors, bankers, and corporate development teams". It makes two short promises: "No workflow interruptions. No security trade-offs." It also describes the plugin as "backed by the enterprise security and permissioning every transaction demands", where permissioning refers to controlling who has access to what. These statements are the listing's own claims about the Datasite plugin, and Tom can pass them to his team with that attribution.